**Adding the local Microsoft 365 connector**

The local Microsoft 365 connector for Claude Desktop on 3P is added by an administrator in one of two interfaces. In the Enterprise Admin Console, go to **Organization settings > Desktop 3P > Connectors** and select **Add** under **Managed MCP servers**. In Claude Desktop's in-app configuration window, open **Connectors** and select **Add server**. Either way, choose **Microsoft 365** under **Built-in servers**, then enter the connector's values such as Tenant ID and Client ID.